The 3-statement-model skill in Anthropic's anthropics/financial-services repository defines two liquidity ratios. The Current Ratio is Current Assets / Current Liabilities and measures short-term liquidity. The Quick Ratio is (Current Assets - Inventory) / Current Liabilities and measures immediate liquidity. They are part of the skill's credit metrics, which Claude places on the Balance Sheet tab only if the user prompts for them or the template explicitly requires them.